**Write first, clear second, look up later**

Details from an old tool result can remain usable after the result itself is gone, provided that Claude saved them beforehand. The order matters in a long Claude API workflow that would overflow the context window: Claude records the details in files, context editing (beta) clears the old results, and Claude reads the files when the details are needed. A summary of finished changes during a many-file editing job is one such record. The files are memory files, and the feature that provides them is the memory tool.